**Two things slack-gif-creator rules out**

The slack-gif-creator skill, published by Anthropic in the anthropics/skills repository for making animated Slack GIFs, gives Claude two prohibitions on drawing. It says not to use emoji fonts, and its reason is that they are unreliable across platforms. It also says not to assume that pre-packaged graphics exist in the skill. For artwork made from scratch, the skill points instead to PIL ImageDraw primitives such as ellipses, polygons, lines and rectangles.